**Capping the dollar cost of one Managed Agents session**

Suppose a team running Claude Managed Agents wants a firm ceiling of five dollars on a single session. It needs a hard limit expressed in money and attached to the session. Claude Platform provides this as the session budget. Units matter when setting it, because the amount is counted in cents: the five-dollar ceiling is written as `"500"`, and an amount of `"5"` would stand for only five cents.